An `errors.jsonl` line holds up to four pieces of information about a failed attempt in a `/claude-api build-eval` run. The failure class, a label for why the attempt failed, and the retry count are always recorded. The `model` and `usage` values are added only when the Claude API call completed. One line corresponds to one failed attempt. In the eval report, every variant (a version of the app being compared) shows its error count next to its case count.